The interactive `org:admin` sign-in sequence for Claude Platform's Admin API requires the latest version of the `ant` CLI. It lists profiles, unsets the API key variable, signs in under a separate profile, and exports the access token:

```bash
ant profile list
unset ANTHROPIC_API_KEY
ant auth login --profile admin --admin
export ANTHROPIC_AUTH_TOKEN=$(ant auth print-credentials \
  --profile admin --access-token)
```

The login makes `admin` the CLI's active profile, and your other shells use it too. Until you switch back, clients in those shells that use the active profile, such as the `ant` CLI, can run as an admin.